The producer of a mobile puzzle game heard that Claude pricing "changed for global endpoints" in the autumn of 2025 and asked engineering to redo the budget for the in-game hint writer. The hint service sends all of its requests directly to the Claude API and uses no cloud provider's version of Claude.

No rework is needed on account of that change. Global endpoint pricing was introduced on September 29, 2025 for two platforms, Amazon Bedrock and Vertex AI, and Claude API pricing was unaffected. The deciding question is which route the requests take. Because the hint writer calls the Claude API, its budget stood as it was on that date. If the studio had been reaching Claude through Amazon Bedrock or Vertex AI, global endpoint pricing would have been the item to review for that traffic.